Losing access to a workspace, or seeing it archived, ends any personal or service account Claude Developer API key that is confined to that workspace. Such a key never works anywhere else, and it is described as scoped to one workspace. The alternative reaches every workspace in which the owner's role allows API use, with the requirement that each Claude API request names its workspace. A key set up that way is scoped to the organization.